**Q: On Claude Platform on AWS, is a Workspace's `external_key_id` simply the KMS key's ARN? That's what I was told.**

Yes, for an AWS KMS key on that platform the value is the key's ARN. The Anthropic Terraform provider's `anthropic_beta_workspaces` reference sets out further conditions for this field, which names the customer-managed encryption key (CMEK) that encrypts the Workspace's stored data.

Your organization's own key must be a single-Region key in the same Region as the Workspace. If the key is outside the Workspace's AWS account, it can be attached only by updating an active Workspace. The key is also validated against the Workspace when it is attached, so a key-policy problem is reported as an error on that request.